`ending_at`, when omitted from a Claude Enterprise Analytics API cost or usage request, defaults to the earlier of two moments: the current time, or 31 days after `starting_at`. The resulting range can run past `data_refreshed_at`, a timestamp included in cost and usage responses. Data after that timestamp is incomplete, and data from before it might be incomplete as well.